FactSet AI-Ready Data is the Claude marketplace listing that brings FactSet's financial data and analytics into Claude through AI-powered tools. Among its 24 tools are these six: `FactSet_MergersAcquisitions`, `FactSet_PrivateEquityVC`, `FactSet_PrivateCompany`, `FactSet_DebtCapitalStructure`, `FactSet_Ownership` and `FactSet_CorporateActivismGovernance`. Like the other tools on the listing, each of these carries the `FactSet_` prefix in its name.